Edits to existing agents go live after every merge at a food-truck locator app, but `environments/staging.yaml`, merged this morning, produced nothing. The build log shows no sign of it being created. The pipeline's deploy line reads `ant apply --yes`.

That line is the likely cause. `ant apply` is the `ant` CLI command that keeps Claude API resources in sync with files, and it tracks what it manages in the lockfile `claude-lock.json`. Run with `--yes` and no path, it reconciles only the files that the lockfile already tracks and skips a newly added one. At a terminal it offers to add untracked resource files, but a CI job has no terminal.

The post-merge command on the default branch should name the project directory:

```bash
ant apply --yes .
```

With the trailing `.`, the command walks the directory and picks up the new environment file.